**Our company has a parent organization with several linked ones underneath. Can a single key read plugin versions in the child organizations?**

Yes, if it is the right kind of key. The Get Plugin Version endpoint of the Claude Plugins API (Claude Enterprise only) has an optional `organization_id` query parameter. A key with the `read:org_audit` or `read:compliance_org_data` scope that was created for all of a parent organization's linked organizations can use it to read a child of that parent instead of the organization the key was created in.

Pass the child's UUID or its `org_`-prefixed ID:

```
GET /v1/organizations/plugins/{plugin_id}/versions/{version}?organization_id={child_org_id}
```

The `read:compliance_org_data` scope is accepted only while the Compliance API is enabled, and a child organization where the Plugins API is not available returns a 404.